Putting a domain in an agent's `allowed_domains` list does not get it past the organization's own restrictions in Claude Managed Agents. A URL, whether requested directly or arrived at through a redirect, has to clear the tool-level `allowed_domains` or `blocked_domains` list and also the organization-level list from the Claude Console's Capabilities page. This double check governs the agent's `web_fetch` tool.